**Q: Our overseas entity has a local agent doing all its filings. I assume the entity-compliance report still shows a calculated due date for it like any other entity?**

It doesn't. For international entities, the entity-compliance skill in Anthropic's claude-for-legal corporate-legal plugin has Claude ask whether a local filing agent or registered office agent handles compliance. If so, the agent's name is noted and the entity is flagged in the tracker:

```yaml
agent_managed: true
```

The report mode then lists such entities separately, with a note to confirm status with the local agent instead of a calculated due date. The tracker can flag when to follow up with that agent.

Claude is also told to ask whether the entity must file group-level reports in that jurisdiction, such as country-by-country reporting, beneficial ownership registers or economic substance filings.